Mei is tuning an alert triage job. Her monitoring script started it 22 times within the hour, she started it by hand 8 more times while testing her prompt, and the next attempt failed.

The job is a Claude Code cloud scheduled task, in research preview. Her script uses the API trigger, an HTTP POST to the task's own endpoint with a bearer token, and each such call is an API fire. Every scheduled task allows 30 starts per hour in one count shared by three actions: **Run now**, API fires, and setting a one-off task to run again. Mei's 22 fires and 8 uses of **Run now** filled that single count.

Over the limit, the action fails until the limit resets. The limit has no overage and is separate from subscription usage, so Mei tries again after the reset.